**The backflush check in data-consolidate**

The backflush check is a test that the `data-consolidate` skill in Claude for Manufacturing runs in code on every actuals row, meaning hours booked against an operation. It sets the following value in either of two cases:

```
actuals_confidence: probable_standard
```

The first case is actual run hours ÷ quantity matching the routing's run standard within 1%. The second is two or more work orders for the same part and operation agreeing on run hours per unit within about 1%. The skill explains: "Real shop time is not that tidy; an ERP posting the standard is."